**Reaching skills outside the usual directories**

In a monorepo, it helps for an agent to search ancestor directories up to the git root when discovering Agent Skills. XDG config directories and user-configured paths are two more optional places to look. An agent that wants to find the many skills people have already installed can follow what some implementations do for compatibility and add the project-level and user-level `.claude/skills/` directories to its scan.